Progress updates, the short notes that Claude Sonnet 5.5 writes between tool calls, arrive as `thinking` blocks with summary text when up-front thinking is off through `"between_tools"`. No additional field belongs in the `thinking` object in that mode. The Claude API expects `{"type": "between_tools"}` and nothing else, just as it expects a bare `type` for `"disabled"` on the models that take that value. The request comes back as a 400 `invalid_request_error` if it also includes `display`.